During review of Java code that defines an agent for Claude Managed Agents (beta), any MCP token in the agent definition is in the wrong place. The definition says which MCP server to use and where it lives, and nothing about how to authenticate. Authentication is kept in a vault, a store of credentials for MCP server URLs, which a session attaches when it is created. The agent-side call, `addMcpServer` on the Anthropic Java SDK's `AgentCreateParams` builder, is therefore given just two values:

```java
.addMcpServer(BetaManagedAgentsUrlMcpServerParams.builder()
    .name("github")
    .url("https://api.githubcopilot.com/mcp/")
    .build())
```